Searching his codebase for places to tune speed, the maintainer of a document-filing agent built on the Agent SDK comes up nearly empty. The checklist he follows assumes code that calls the Claude API directly.

Latency levers are the changes that can shorten a wait, and two things limit which ones he can pull. First, which levers are available differs by platform, so the platform the project runs on has to be established early. Second, where a project runs on a framework such as the Agent SDK or Managed Agents, the framework sets many of these levers, and the application code controls only some of them.

His first step is an inventory from the code: the platform, the model and settings in use, whether it streams and caches, and which levers his code controls. Those are the candidates to time on his own workload.